The SDK worker is the route to custom tools in a self-hosted Claude Managed Agents environment, where your own infrastructure executes tool calls. To add or replace tools, create `AgentToolContext(workdir=, client=, session_id=)`, build tools from it with `beta_agent_toolset(env)` in Python or `betaAgentToolset(env)` in TypeScript, and hand the resulting tools to the lower-level `tool_runner()`. The command-line alternative, `ant beta:worker poll`, cannot do this, because its toolset is fixed at `bash`, `read`, `write`, `edit`, `glob` and `grep`.